**`accept-encoding: identity` in the Anthropic Ruby SDK**

Streaming requests from the `anthropic` gem carry the header `accept-encoding: identity`. Without it, every event arrives in one burst at the end rather than as the stream proceeds. The repository's CLAUDE.md pairs this with another transport detail: leaving `Net::HTTP#read_body` early takes `throw`/`catch`, not `break`. Both appear among the transport slips that contributors are warned about.